**Q: We run the Claude apps gateway. Is there a way to reject a pending sign-in, and does anything tell us before our certificate runs out?**

Claude Code 2.1.290 addressed both. The Claude apps gateway's sign-in approval page gained a Deny button. Pressing it ends the pending sign-in, and the terminal that was waiting on that sign-in stops within seconds.

For the certificate, the same release made the gateway log a warning during the last 30 days before expiry. The certificate in question is the one that the gateway presents to the identity provider. Because the warning is written to the gateway's log, that log is the place to watch during the 30-day window.